Bad credentials, an aging token and a mistaken secret are three possible reasons a Zoom Meeting SDK app fails to authenticate. Using the wrong secret can show up as an invalid signature, and calls for verifying the SDK Secret. A JWT that is too old can show up as an expired token, fixed by generating a new signature. Invalid credentials can show up as failed auth, which means checking the SDK Key and Secret. The partner-built Zoom plugin for Claude gives this advice under "Authentication Issues" in its Meeting SDK troubleshooting guide.